**My backend runs as a service account. How do I let it call Claude Models on Google Cloud (Anthropic managed)?**

Add an IAM binding on the project that gives the service account `roles/claude.user`. With the gcloud CLI:

```bash
gcloud projects add-iam-policy-binding my-project-id \
  --member="serviceAccount:my-app@my-project-id.iam.gserviceaccount.com" \
  --role="roles/claude.user"
```

Swap in your own project ID for `my-project-id` and your service account's address for the example one. The `serviceAccount:` prefix on `--member` identifies the kind of principal. Claude User is the predefined role that covers sending messages, counting tokens, and managing batches, files, skills and Claude Managed Agents resources. A new grant can take a moment to apply, so an immediate permission error may clear shortly.